**Since our app started answering tool calls early and sending the output later, a multi-line rule stopped firing. Connected?**

Very likely. That pattern is async tools, and in Inference hooks (Claude Enterprise only) both the immediate answer and the later output reach your AI security server as `tool_result` blocks. The API can add short text for Claude to the transcript, for example a header in a result or a prefix on each line of late output. A rule that spans lines, or depends on where a line starts, can miss that output.

Match inside a line where you can:

```python
hit = any("DROP TABLE" in line for line in block["content"].split("\n"))
```

This Python check still works when a prefix comes before the phrase.